Fixing an output format, skipping a preamble, resuming interrupted output, and reminding the model of context each have their own method on Claude Haiku 5.5 in the Messages API. Formats use structured outputs, and classification can use tools with enum fields. The system prompt asks for a direct answer to avoid preambles. The user turn carries context reminders and also continuation requests, such as "Your previous response was interrupted and ended with `[previous_response]`. Continue from where you left off." These four methods replace assistant prefill, the trailing assistant turn that Claude Haiku 5.5 refuses with a 400 error.